An integration engineer at a logistics firm is configuring an outbound proxy that passes along only the request headers on an approved list. One internal job removes old shipping documents from the Claude API, and she wants to know which Anthropic-specific headers that job might send.

For the Claude API's Delete File endpoint (`DELETE /v1/files/{file_id}`), the listed headers are `anthropic-version` and `anthropic-workspace-id`. Each one takes a string value, and each one is optional. In a request they look like this:

```bash
-H 'anthropic-version: 2026-10-21'
-H "anthropic-workspace-id: $ANTHROPIC_AWS_WORKSPACE_ID"
```

The first line appears in the curl examples for every platform, while the second appears in the example for Claude Platform on AWS. She adds both names to the approved list, alongside the authentication header that her platform uses.